An API version, a set of beta flags and a workspace ID can each accompany a Claude API request that downloads a skill version's zip archive from `GET /v1/skills/{skill_id}/versions/{version}/content`. The beta Download Skill Version Content endpoint marks all three headers as optional. The version string goes in `anthropic-version`, the array of AnthropicBeta values in `anthropic-beta`, and the workspace string in `anthropic-workspace-id`.